A meeting number collected by an Electron app should have its format validated first, and the call to Zoom's Meeting SDK should come afterward. This validation appears as one of three operational checks, listed next to normalizing role-specific fields and applying settings defaults. All three belong to the Join Meeting Pattern, an Electron Meeting SDK example supplied by the partner-built Zoom plugin for Claude, which is kept in the anthropics/knowledge-work-plugins repository on GitHub.